# Four mistaken assumptions about Claude Managed Agents requests

Claude Managed Agents is in beta and requires the header `anthropic-beta: managed-agents-2026-04-01`. An *agent* is a stored configuration created with CreateAgent. A *session*, created with CreateSession, runs that agent in an environment. Each belief below sounds reasonable and is wrong.

**"An `amount` of `"500"` gives the session $500."** It gives $5. The session's `budget` is a hard cap on list-priced spend, and its `amount` is a string that counts cents. The body below caps spend at $25:

```json
{
  "budget": {
    "type": "limit",
    "max_list_cost": { "amount": "2500", "currency": "USD" }
  }
}
```

**"A plain agent ID fixes the configuration that I tested."** Writing `"agent": "agent_abc123"` in CreateSession is shorthand for the latest version of that agent. A particular version is chosen with the object form, `{type: "agent", id, version}`.

**"The MCP server and its credential go in the same request."** They are split across two objects. The agent lists the server in `mcp_servers`, for example `{"type": "url", "name": "github", "url": "https://api.githubcopilot.com/mcp/"}`. That array allows 20 servers at most, and no two may share a name. The session attaches vault credentials, which cover MCP auth and environment variables, through the optional `vault_ids` array, such as `["vlt_abc123"]`.

**"Every member of `multiagent` is off until I enable it."** With type `multiagent_20261001`, only `advisor` starts disabled, and enabling it requires a `model`. The other two members, `workflows` and `subagents`, default to enabled. All three are optional and take `{type: "enabled"}` or `{type: "disabled"}`. An existing agent may still carry the older `coordinator` type instead.